**The OpenTelemetry tracer provider and Anthropic Java SDK calls**

`SdkTracerProvider` is the OpenTelemetry for Java object that processes the spans, the timed records of operations, that a program produces. For the Anthropic Java SDK, its timing matters: the provider has to be registered before the first Claude API call that should be traced. In the global setup, `buildAndRegisterGlobal()` performs the registration, so that statement runs ahead of the calls.

```java
OpenTelemetrySdk.builder()
    .setTracerProvider(tracerProvider)
    .setPropagators(ContextPropagators.create(W3CTraceContextPropagator.getInstance()))
    .buildAndRegisterGlobal();

var client = AnthropicOkHttpClient.fromEnv();
// ... make calls ...
```